A developer maintaining an elevator-maintenance dispatch agent wants services to learn about a new key before any token is signed with it. The worry is that merely listing the key will make the server start using it.

It won't. In self-hosted Claude Managed Agents, publishing a key and signing with it are separate. `agent_identity.published_key_files` (environment variable `CMA_AGENT_IDENTITY__PUBLISHED_KEY_FILES`, no default) holds the paths of extra PEM public keys to include in the key set, and it is meant for rotating the signing key. A listed key is only published. The key that signs agent tokens is the one configured in `key_file`, `key_secret` or `kms_key`.

The list reaches your web host once it is given to `export-issuer` and those files are published again. After every key change, update the key set at each URL that serves your keys.